Commercial rates in the Claude for Manufacturing plugin are resolved per `shared/secret-config.md` in a fixed order: an `MFG_*` environment variable first, then a confirmed rate, then a placeholder. When no rate is on file by either route, the gaps list names the rate, never its value, and each consuming skill states the limit. `quote-build` blocks the line the rate feeds, `daily-production-report` prices scrap only and states that downtime is unpriced, and `breakdown-diagnosis` reports downtime in hours only.